**Worked example: fitting arrow labels in a `tres-tx-story` diagram**

The `tres-tx-story` skill in the TRES Finance plugin for Claude Code draws token movements as labelled arrows. Each movement is a sub-transaction in `children[]`, which supplies `amount` and `asset.assetClass.symbol` along with `fiatValue`, `type` and the counterparties. A label is the amount, a space and the symbol.

Amounts are formatted by size. From 1,000,000 up they look like "1.2M", with one decimal. From 1,000 up they look like "264K" or "12,233". Values of 1 or more keep at most 2 decimal places, and smaller values keep up to 4 significant figures.

Width is estimated at 7 pixels per character and compared with the arrow's x-span less a 20px safety margin. The left gap (wallet to contract) spans 112px and takes at most 13 characters. The right gap (contract to wallet) spans 96px and takes at most 11.

*Case 1.* A wallet sends 12,233 USDC to a contract. The symbol has 6 characters or fewer, so it stays unchanged. "12,233 USDC" has 11 characters, or 77px, and fits the left gap.

*Case 2.* A contract returns 0.033 ETH. "0.033 ETH" has 9 characters, or 63px, and fits the right gap.

*Case 3.* A contract returns about 264,000 units of a compound LP token. Such symbols become "LP tokens", as do symbols longer than 10 characters or containing `+`. "264K LP tokens" has 14 characters and is too wide. The first remedy is an amount with 1 significant figure, but "300K LP tokens" is just as long, so the label falls back to the symbol alone.

Symbols of 7–10 characters are kept only when the full label fits.